After a long weekend, a developer at a solar-panel monitoring business reruns Friday's TypeScript script that links the firm's cloud bucket to a Claude workspace. Nothing in the code changed, yet the call now comes back with a 401 error.

The script talks to the Admin API to set up customer-owned storage, the Enterprise Frontier Safeguards (EFS) beta feature that keeps Sealed Safety Data in a bucket the company owns. Those requests authenticate with an access token that has the `org:admin` scope, and that token is short-lived. For a 401, the remedy is to get a new token from an account that has the admin role and set it again:

```bash
export ANTHROPIC_AUTH_TOKEN="new-access-token"
unset ANTHROPIC_API_KEY
```

The same fix applies with cURL, the `ant` CLI, and the other Anthropic SDKs.